An old deployment project is being wound down at a games studio, and Darnell, its build engineer, has the ID of a workload identity federation rule tied to it in the studio's Claude API organization. He wants to look at the rule, then decide between editing it and retiring it.

Looking comes first, with the Claude API's Get Federation Rule:

```
GET /v1/organizations/federation_rules/{federation_rule_id}
```

If Darnell chooses to edit, Update Federation Rule is a `POST` to that identical path. If he chooses to retire the rule, Archive Federation Rule adds one segment:

```
POST /v1/organizations/federation_rules/{federation_rule_id}/archive
```

All three operations share an authentication condition: they turn away Admin API keys and need an OAuth access token scoped to `org:admin`. Darnell can obtain one with `ant auth login --scope org:admin` or through a workload identity federation rule.